**Can Claude react to GitHub activity from Slack?**

Reacting to a comment, a failed check, or a merge is possible, as long as the activity happens on a single pull request that Claude was asked to follow. A trigger on wider repository events, like each newly opened pull request, can't be created from Slack. The only mechanism Claude Tag has for responding to GitHub events is the pull request subscription.